When an identity provider sends no email address during sign-in, Claude for Government refuses the attempt. A tenant administrator corrects this by adjusting the sign-in configuration at the identity provider or by working under **Attribute mapping**. The Readiness page of the tenant admin portal reports these refusals through the tenant-level check **Fix the identity provider's email attribute**.